# Handover note: running our Claude API Terraform configurations

Welcome to the platform team. You now own the configurations that use the Anthropic Terraform provider against the Claude API, so here is how credentials work day to day.

Start every change by looking up the scope that the affected resources need. Only then pick a credential. Our pipelines and scheduled jobs use Workload Identity Federation. When you run Terraform by hand on your laptop, use a profile created by `ant auth login`.

A login needs no follow-up. Whichever profile you signed in to last becomes the active one, and the provider finds it without an environment variable. Keep that in mind after organization work:

```sh
ant auth login --profile admin --scope org:admin   # admin is now active
ant profile activate default                       # back to default
```

If Terraform seems to ignore your login, inspect your shell. An exported `ANTHROPIC_API_KEY` or `ANTHROPIC_AUTH_TOKEN` takes precedence over a profile, and the provider gives no warning when that happens. Unset the variable, and take it out of any startup file or job definition that exports it.

One arrangement is immune to stray variables. A provider block that sets the `profile` argument always uses that profile and disregards every other credential in the environment. Set it when a configuration must run under one specific profile.

Finally, a rule about our shared runners: they never hold a long-lived organization admin credential. The Anthropic provider is not the only thing that sees the environment. Provisioners, external data sources, and other providers in the same configuration can read credentials from it too.